Rania administers Claude Tag for an engineering organization and wants to script her setup in TypeScript. When a team forms she needs a new grouping for it, when the team is rebranded she needs to change the name, and one shared code repository should be attached without write access.

Claude Tag Bundles cover these tasks in the Anthropic TypeScript SDK, across two releases. Version 1.21.0, released on 2026-12-14, added read-only repositories to Claude Tag Bundles, which fits the shared repository. Version 1.25.0, released on 2026-12-22, added support for creating and renaming Claude Tag Bundles, along with support for Bundle credentials and domains. Since her script creates and renames Bundles, Rania needs version 1.25.0 or later. Versions 1.21.0 through 1.24.0 would give her the read-only repositories but not creation, renaming, credentials or domains.